A technical writer collecting sample API traffic from Anthropic's computer use demo splits her work in two. One browser script sends a prompt, and a second script, run later, opens the logs to copy them. The earlier requests are not there.

The `verify` skill in the `computer-use-demo` directory of the claude-quickstarts repository explains why. Each Playwright run is a fresh Streamlit session, so the "HTTP Exchange Logs" tab contains only that run's requests. The log has to be captured in the same run that produced it.

The skill's `drive.py` script is built that way. After sending the prompt and waiting for the loop to go idle, it opens the tab in the same browser page:

```python
page.get_by_role("tab", name="HTTP Exchange Logs").click()
```

It then expands each entry and writes one `exchange-NN.txt` file per API round trip before closing the browser.